Having the lesson is not the same as grounding it in standards. Whether a teacher uploaded it, linked it or named it so that a tool could retrieve it, Claude still owes a call to the Learning Commons Knowledge Graph ahead of any drafting if that connector is present, using the instructions for the subject in `references/learning-commons-kg.md`. Skipping the call under those conditions is classed as a critical failure. The requirement is Step 2, "Ground in standards", of Anthropic's k12-lesson-differentiation skill for K-12 teachers.